Planning ahead, the lead developer of a wedding-planning app asks whether a freshly created machine identity can work in every Claude workspace the company has, or only in some. The app uses the organization's default workspace for experiments and a second workspace for production.

The identity in question is a service account (`svac_...`) in Workload Identity Federation (WIF), the non-human identity that federated tokens act as. A service account must be a member of a workspace before federated tokens can act in it. Every service account has an implicit membership in the organization's default workspace, so the experiments need no membership step.

Production is a different workspace and needs an explicit membership first. The Claude Admin API adds one with `POST` on this path, and `GET` on it shows the memberships:

```
/v1/organizations/service_accounts/{service_account_id}/workspaces
```

The request carries an `org:admin` OAuth access token and the API version header.